**Logging `stop_details.category` and `model`**

`stop_details.category` holds the category of a Claude API refusal, and `model` names the model in the response. Recording both for each refusal shows which prompts and which models produce refusals. The spelling of the category field depends on the SDK language:

| Language | Field |
|---|---|
| Java, PHP | `stopDetails.category` |
| C#, Go | `StopDetails.Category` |

A refusal is recognized by `stop_reason` having the value `refusal`.